**I've read that three different actions switch on Access Transparency. Is that the list for Claude Platform on AWS as well?**

The AWS list is shorter. With Enterprise Frontier Safeguards (EFS) or Enterprise Data Controls, Access Transparency, which records each time someone at Anthropic views your data, has two triggers on Claude Platform on AWS: turning on EFS for a workspace, or attaching a customer-managed key to it. Either action enables it for that one workspace only. The third trigger you've seen, turning off Anthropic Human Review, is listed for Claude Platform and for Claude Models on Google Cloud (Anthropic managed). On Claude Platform on AWS, using EFS is the only way to turn Anthropic Human Review off.